Keeping a long set of captions in one consistent voice takes three habits. First, pick 2–3 voice markers (short descriptions of tone) out of the brief before any drafting starts. Second, go back to the first draft caption ahead of every new one. Third, when the owner says a caption sounds wrong, re-read it and mark it as the point from which the remaining drafts are recalibrated. Claude is told to work this way, as a guard against voice drift, by social-content-engine, a skill in Anthropic's small-business plugin.